**I'm replacing the Claude SDK with our in-house HTTP client. What retry signals from the server do I need to reimplement?**

Two response headers. `x-should-retry`, whose value is `true` or `false`, answers whether another attempt should happen, and the Claude SDK obeys it whenever it's present. `retry-after` answers how long to pause, and the SDK waits for as long as it says.

Your client should honor both in the same way. It also needs two things of its own: backoff between attempts, which covers responses that carry no `retry-after`, and a retry limit, so that a request that keeps failing eventually stops. For reference, the SDK's defaults are two retries and exponential backoff from 0.5 to 8 seconds.